After wiring parser checks into his prompt tests, a developer named Kofi runs the evaluation for the first time and stares at the result. His manager asks whether the number is good, and he has no idea what to answer. Until now, he judged prompt edits by skimming a few of Claude's outputs.

In code-based grading, as taught in the Claude Academy course "Claude with Google Cloud's Vertex AI", that first run produces a baseline score. The baseline is not inherently good or bad. What counts is whether refining the prompt raises it. Kofi records the number, edits the prompt, for example by adding "Do not add any comments or commentary or explanation", and runs the evaluation again. Comparing the two scores gives him a quantitative measure of prompt engineering progress in place of subjective assessment, and the change between runs is what he reports to his manager.